Exporter.dev is a plugin listed in the Claude marketplace, the directory of plugins on claude.com. Its listing describes the plugin in one line: "Search and read your Linear and Notion, and see what changed." That description names three activities. A user can search their Linear and Notion content, read that content, and see what has changed in it. Linear and Notion are the two services that the Exporter.dev listing names.